**New to this: a teammate sent me a hook command to paste into my Claude Code settings. How much can it actually do on my machine?**

Anything your own account can do. A command hook is a shell command that Claude Code executes automatically at a point in the session, such as after a tool call, and it runs with your full user permissions. Any file your user account can reach, the hook can read, change, or delete.

So treat the snippet like any script you are about to run yourself. Read through every command to see what it touches, and test it before you add it to your Claude Code configuration. The same review applies to hook commands you write on your own.